Optimization tips for the tool search tool on the Claude API include one that concerns the system prompt. The tool lets Claude search a catalog and load only the definitions it needs, and the recommendation is to add a system prompt section describing which categories of tools are available. A short statement is enough to serve as that section, for example:

```text
You can search for tools to interact with Slack, GitHub, and Jira.
```